**Q: If I list a tool under `configs` in my MCP toolset, I assume that replaces `default_config` entirely for that tool. Right?**

No, the values merge one field at a time. In the MCP connector (beta, Messages API), the `mcp_toolset` entry configures a remote Model Context Protocol server's tools. For each setting, the tool's own value in `configs` wins, then the set-level `default_config`, then the system default (`enabled: true`, `defer_loading: false`).

```json
{
  "type": "mcp_toolset",
  "mcp_server_name": "google-calendar-mcp",
  "default_config": {
    "defer_loading": true
  },
  "configs": {
    "search_events": {
      "enabled": false
    }
  }
}
```

`search_events` gets `enabled: false` from `configs` and still picks up `defer_loading: true` from `default_config`. Every other tool gets `enabled: true` from the system default and `defer_loading: true` from `default_config`. Deferred loading means a tool's description isn't sent to the model initially.